A driving school is writing a runbook for the day its lesson-booking server changes, for instance when `book_lesson` gains a field for manual or automatic cars. The server speaks MCP (Model Context Protocol), and its tools are wrapped as custom tools by a self-hosted sandbox worker for Claude Managed Agents (beta). The draft runbook has a single line: restart the worker.

The procedure has two steps, in this order:

1. Declare the changed tools again. This can be done on the agent. It can also be done on an existing session through an agent configuration update, provided that session is idle.
2. Restart the worker. It lists the server's tools only once, at startup, and cannot add tools to a running session.

The declaration tells Anthropic what each tool's name, description, and input schema are, while the restart refreshes what the worker actually serves.